In the Claude Science desktop app, Amara had a Specialist that her group kept asking to borrow. After adding her work to Claude, she looked for it among her skills so she could pass it on, but that is the wrong place.

Specialists added from the Claude Science desktop app come over as plugins. A plugin is the package that bundles several skills with the connectors they use. It is shared the same way as a skill, but from the plugins page at claude.ai/customize/plugins/yours. Amara opens the plugin's menu there, selects **Share**, and adds her teammates.

Sharing a plugin, including one that began as a Specialist, needs a Team or Enterprise plan.